A municipal water utility's maintenance assistant reads two things for field crews: pump performance charts and piping drawings. It runs Claude Sonnet 5.5 at `medium` effort. After the developer added a zoom tool, chart answers got better, yet answers about the piping drawings stayed the same.

That split is expected, because the benefit of crop, zoom and code-running tools depends on what the image is. Claude Sonnet 5.5 gains from them on charts at every effort level. On technical drawings the gain begins only at `high` effort and is largest at `xhigh` and `max`. Effort is the main control for how much the model thinks, and with it quality, latency and cost.

So the developer can keep the zoom tool on both request types, leave charts at `medium` if the results are good enough, and send the piping drawings at `high` or above.